An urgent change to an MCP tunnel in Claude Enterprise can still go out through Helm while a digest problem is open with your Anthropic account team. Keep the digest that you already verified in the command, and take the chart version, written as `:<chart-version>`, off the chart address. The registry's digest in the error message is no substitute, since it may identify a replaced chart. This workaround is for the Helm error `chart reference digest mismatch`. It covers research preview tunnels only when they run release 3.0.0 or later.